A travel writer has a folder of photos from a coastal walk and prefers to see things laid out visually. She would like to upload files and look over her upcoming posts without leaving her conversation with Claude.

The MakeBox for Pinterest plugin includes pinterest-workspace for this. It opens the MakeBox for Pinterest panel beside the chat. In that panel she can create Pins with file upload, and she can review the queue, her boards, the journal and analytics. One condition applies: pinterest-workspace works only when the client, meaning the application in which she uses Claude, supports MCP Apps. The writer should therefore confirm that her client supports MCP Apps before relying on the panel. If it does, she can upload the coastal photos there and check the queue alongside the chat.